Dmitri's Claude Code plugin fixes failing JavaScript tests. To check it properly, Claude has to change files and run the project's test command during each test case, and a read-only session can't do either.

With `claude plugin eval` (Claude Code v2.1.269 or later), the tools `Bash`, `Write`, `Edit`, `WebFetch`, and `WebSearch` must be granted through `--allow-tools`:

```bash
claude plugin eval . --allow-tools Write Edit "Bash(npm test *)"
```

This line grants `Write`, `Edit`, and shell commands that start with `npm test`. The grant covers every case in the run, so Dmitri's other cases receive the same tools. The target `.` comes before the option because `--allow-tools` takes a list.

Any `Bash` grant runs under Claude Code's OS-level sandbox, and runs are refused on a machine that has no sandbox backend.